Code execution, text editor and bash differ on Claude Platform in where they run. The code execution tool runs server-side, which leaves the developer with no client-side sandbox to manage. The text editor tool and the bash tool are client-executed, meaning the application controls which files and commands are accessible. If an agent built from text editor and bash operates on untrusted code, pair it with a constrained working directory and a command allowlist.